For weeks, an internal HR question-answering bot got steady prompt cache reads on the Claude API. Then the usage data showed the reads falling off, and employees began waiting longer for the first word of each answer. The developer searched recent commits, found nothing suspicious, and started logging requests to compare them by eye.

Cache diagnostics is the Claude Platform feature for this case: when cache reads drop for no visible cause, it shows what changed. The possible causes are varied, since a change to the model, the tools or a request setting, or an edit to anything already sent, can restart the cache.

The developer should look up the feature's current availability and parameters, then use cache diagnostics to identify the change. After holding that part of the request steady again, the usage data will show whether cache reads have come back.